**`abort()`, `Close`, `close()` and other ways to end a thread stream**

These calls end a stream that your code has stopped reading, which frees the thread for its next turn. They apply to the Claude SDK helper for message threads (beta), the feature that stores a conversation on the server between requests.

| SDK | How to end the stream |
| --- | --- |
| Python | Leave the `with` block |
| TypeScript | Leave the loop or call `abort()` |
| Go | Call `Close` |
| Java, Ruby, PHP | Call `close()` |
| C# | Dispose of the enumerator (leaving `await foreach` does this) |

Reading to the end is the normal path, since the helper records the response when the stream reaches `message_stop`.